**Schema object built. How do I attach it to the request in Java? Claude Opus 5.6, structured outputs.**

Wrap it twice, then pass it to the params builder. In the Claude Java SDK, the raw `JsonOutputFormat.Schema` goes into a `JsonOutputFormat`, which becomes the `format` of an `OutputConfig`. Both classes live in `com.anthropic.models.messages`.

```java
AnthropicClient client = AnthropicOkHttpClient.fromEnv();

// schema is the JsonOutputFormat.Schema built earlier
OutputConfig outputConfig = OutputConfig.builder()
    .format(JsonOutputFormat.builder().schema(schema).build())
    .build();

MessageCreateParams createParams = MessageCreateParams.builder()
    .model(Model.CLAUDE_OPUS_5_6)
    .maxTokens(1024)
    .outputConfig(outputConfig)
    .addUserMessage("Extract the product and its availability: the blue kettle is sold out.")
    .build();
```

Send it with `client.messages().create(createParams)`, and the JSON that follows your schema arrives in the response's text content block. Check the schema first: every object needs `additionalProperties` set to `false`, and unsupported features return a 400 error.